Tenants of an apartment building report leaks and broken lights to a maintenance chatbot. The developer wants to tie each chat to a tenant's account. The plan is for the bot to reply with a personal link, such as `https://example.com/login?token=abc123`, to a page with a Claude login button.

Sign in with Claude (in beta) can't be started in either place. A sign-in must complete on the device that started it, and with a chatbot the callback can't reach that device, so the bot must not start one.

The linked page is excluded too. It identifies the chatbot's user from a token in its URL, which a person can forward to someone else. Replacing the token with a short code that the bot displays changes nothing, because that code can be forwarded as well. The same limit applies to pages that identify an app's user this way.